**I'm new to Tineo. How do my plans get into it in the first place? Do I have to type everything?**

Typing is only one of four routes into Tineo, the travel-planning service with a plugin in the Claude marketplace. You can add plans directly yourself. You can forward booking confirmations. You can connect an email account, provided it is one that Tineo supports. Or you can tell Claude, once Tineo is connected to it, or Tineo's own assistant what you want to add or change. For example, you might forward a hotel confirmation and then tell Claude to add a dinner on the second evening. These changes update the Tineo itinerary and do not make or alter reservations with travel providers.